A weather-alert service drafts storm bulletins with Claude from a pod on a k3s cluster. The developer has mounted the pod's token file and registered the cluster in the Claude Console, but the app has no idea where the file is or which account it should act as.

Workload Identity Federation (WIF) exchanges a Kubernetes projected service account token for an Anthropic access token. On a self-managed cluster, the pod spec passes the settings through five environment variables: the token's path, plus the IDs of the federation rule, organization, Anthropic service account and workspace.

```yaml
env:
  - name: ANTHROPIC_IDENTITY_TOKEN_FILE
    value: /var/run/secrets/anthropic.com/token
  - name: ANTHROPIC_FEDERATION_RULE_ID
    value: fdrl_...
  - name: ANTHROPIC_ORGANIZATION_ID
    value: 00000000-0000-0000-0000-000000000000
  - name: ANTHROPIC_SERVICE_ACCOUNT_ID
    value: svac_...
  - name: ANTHROPIC_WORKSPACE_ID
    value: wrkspc_...
```

The path here assumes a projection with `path: token` mounted at `/var/run/secrets/anthropic.com`. `ANTHROPIC_WORKSPACE_ID` is required when the rule covers multiple workspaces.